Two services power a pharmacy chain's stock assistant: one in Python, one in PHP. Both let Claude call a supplier-lookup function. When the supplier is down, the Python logs show a complete stack trace and the PHP logs show nothing.

Both services use the tool runner, the beta SDK helper for the Claude API that runs tools in a loop, and its logging depends on the language. Whenever a tool raises an unhandled exception, the Python SDK records the full exception, stack trace included, through the standard `logging` module. It is the only SDK that logs a failed tool. For the PHP service, or any other non-Python one, the fix goes inside the tool function: catch the exception, log it there, and then either return a result or rethrow it.